**`thinking.type.enabled` on an unsupported model**

The `enabled` thinking type turns on extended thinking, the deprecated mode with a fixed `budget_tokens` budget. A Claude model that has no extended thinking refuses it with a 400 `invalid_request_error`:

```text
"thinking.type.enabled" is not supported for this model. Use "thinking.type.adaptive" and "output_config.effort" to control thinking behavior.
```

Migrate the Claude API request away from `budget_tokens` to adaptive thinking and effort.